A cloud engineer at a logistics firm, Tomás, keeps a hand-written list of every change to which cloud account the company's desktop AI app signs in to. Colleagues forget to update it, so he wants a recorded history.

He can read it from `claude_desktop_deployment_configuration_updated` activities, which GET `/v1/compliance/activities` in the Compliance API returns when the Claude Desktop deployment configuration is created or replaced. The optional `identity_settings_changed` array names the changed inference settings by path. It covers:

- the provider itself (`inference.provider`) and its region
- the Vertex AI project
- the Azure AI Foundry resource and tenant
- the Bedrock sign-in account, role and region
- the credential kind
- the AWS region handed to a credential helper program
- the OAuth / OIDC / workforce client ids, audience and billing project

The array tells Tomás that a setting such as the Bedrock role changed, but it never includes the values.